An IT lead at a property company is reviewing integrations. She has seen many that only pass single requests to a system, and she needs one that can carry a job with several steps through to the end. She asks whether connecting Claude to AppFolio offers that.

The AppFolio Realm-X listing in the Claude marketplace claims that it does. It says: "Through this connector Claude gets more than just API access – it can talk agent-to-agent with Realm-X and handle multi-step processes from prompt to completion." An API is a programming interface through which one program calls another. Agent-to-agent means that Claude and Realm-X communicate with each other as agents.

By the listing's description, a user gives Claude a prompt, and Claude talks with Realm-X and handles the multi-step process until it is complete. The listing adds that the user's AppFolio permissions securely govern all activity.